The ad-manager skill in Anthropic's Small Business plugin tells Claude to map the column headers of an ad export instead of assuming them, because names differ by platform and by export settings. Spend may be `Amount spent (USD)`, `Cost` or `Total spent`. Impressions may be `Impressions` or `Impr.`, and clicks `Clicks (all)`, `Link clicks` or `Clicks`. Results show up as `Results`, `Conversions`, `Leads` or `Purchases`. Cost per result is `Cost per result` or `Cost / conv.`, or it can be computed. The date range usually sits in a header row above the table, not in a column.